# Code review: a one-time ZDR approval check in the Claude API Python SDK

**Background.** The team's customers ("end customers") apply directly to Anthropic for zero data retention (ZDR) on Covered Models. The team keeps a ZDR workspace for approved end customers and a 30-day retention workspace for the rest. Each end customer has a user profile.

**Submitted change.** The author proposes running this script once during onboarding, with `profile_id` set to the end customer's user profile ID, and assigning a workspace permanently from its output:

```python
import anthropic

client = anthropic.Anthropic()

profile = client.user_profiles.retrieve(profile_id)

print(profile.programs)
```

**Comment 1: the call is correct.** `client.user_profiles.retrieve(profile_id)` fetches the profile, and `profile.programs` holds the approval information.

**Comment 2: name the field and the value.** The runbook says to "look for the exemption." State the path instead: `programs.efs.features.data_retention_exemption.status`. It equals `"active"` when Anthropic has approved the end customer.

**Comment 3: define the default.** Every other value, and an absent status, means that the requests stay in the 30-day retention workspace. Don't plan to log a reason from the response, because it supplies none.

**Comment 4 (blocking): one check isn't enough.** Anthropic can withdraw an approval after granting it. API errors won't reveal that, since a request sent through the wrong workspace succeeds without an error. Run the check on a schedule for every end customer's profile, and return the customer's requests to the 30-day retention workspace as soon as the status is no longer `active`.